Counting the plugins in a Claude Enterprise organization usually remains possible when the organization's customer-managed encryption key is out of service. A script doing the count gets most fields unchanged and loses only the encrypted ones, since `description`, `components`, `display_name`, `release_notes`, and `manifest_version` arrive as `null`. The script should still be ready for a `503`. The calls that behave this way are the read and list endpoints of the Plugins API, for example:

```
GET /v1/organizations/plugins
```